**Troubleshooting: an expected Access Transparency event is missing**

**Symptom.** Access Transparency, which records Anthropic personnel's access to your Claude content, is enabled, but an event you expected is absent from your copy of the Compliance API Activity Feed. Check these causes in turn.

**The content predates coverage.** The feature applies from the time it is enabled for the organization or workspace, and coverage can take up to 2 hours to begin. Content that was already in retention at that point might produce events, though Anthropic does not guarantee it. Reliable coverage starts on the enablement date.

**The event has not arrived yet.** Delivery of `anthropic_access` (view) and `cmek_preserve` (preservation) events can take 2 business days from the action they describe. An alert built on this feed will not fire in real time. To understand a particular event's timing, remember that `accessed_at` marks the access itself and `created_at` marks Anthropic's recording of it.

**Your poller skipped it.** Code that assumes the feed's usual 1-minute indexing lag can miss these two event types, which may become visible up to 2 business days after `created_at`. A poller using adjacent, non-overlapping `created_at` windows can move past an event before it is indexed. Extend consecutive windows so they overlap by at least 2 business days.

**The content went through an uncovered API or tool.** The Message Batches API and the Files API on `api.anthropic.com` are excluded, matching their status under zero data retention (ZDR). The Claude Console Playground is excluded as well.

**The content came from an uncovered plan.** Neither Claude for Enterprise (claude.ai seats) nor Claude for Work generates these events, and the consumer plans Free, Pro, Max and Ultra are ineligible.